Reading the logs of a research agent, an operations engineer spots calls to a tool that nobody on the team switched on, and wants to know what it is and whether it has its own setting. In Anthropic's Chat SDK × Claude Managed Agents quickstart (`managed-agents/chat-sdk` in `anthropics/claude-quickstarts`), that tool is `repl`.

`repl` is the toolset's built-in programmatic tool calling. The agent writes short scripts that compose the tools that were enabled, for example `await web_search(...)` in a loop, and those scripts run inside the same session sandbox.

It is not individually configurable. The names accepted by the per-tool `configs` setting are:

```
bash, edit, glob, grep, read, web_fetch, web_search, write
```

`repl` is absent from that list, so the engineer has no entry of its own to adjust.